**Signing in to an MCP server at `gmail.mcp.claude.com` and similar hosts**

Some Model Context Protocol (MCP) URLs belong to connector hosts that Anthropic runs and that authenticate through a third-party identity provider. Examples are `gmail.mcp.claude.com`, `gcal.mcp.claude.com`, and `microsoft365.mcp.claude.com`. If your own server entry in Claude Code uses one of these URLs, a local OAuth sign-in isn't supported, whether you start it from the `/mcp` panel or with `claude mcp login`. What you see instead is the server's name in quotes followed by `is Anthropic-hosted and doesn't support local OAuth`.